The Zoom Mail REST API is the server-side interface for email operations in Zoom Mail. Its base URL, as given in the Zoom Mail reference of the partner-built Zoom plugin for Claude, is shown below. A message is sent with a POST request to `/emails/mailboxes/{email}/messages/send`, where `{email}` is the address of the mailbox that sends it.

```
https://api.zoom.us/v2/emails
```